# Decision Guide: How Much Autonomy to Give an AI Agent

Teams that combine people with AI agents have to decide what an agent may do on its own. Claude Academy's course "Building Effective Human-Agent Teams" lists gradual release among its four principles of healthy teams, alongside clear roles, a written north star (the team's goal), and the right information access. Its guidance on trust is that trust accumulates over time: autonomy should match the reliability an agent has shown, and any expansion should be deliberate.

**Is this one of the team's most important decisions?**
If so, human judgment applies. A human-agent team runs on one roster, one set of artifacts and one working space, and within that shared setup people weigh in on the decisions that matter most.

**Has the agent demonstrated reliability yet?**
If it has shown little so far, grant correspondingly little autonomy. An agent that has just begun preparing a weekly status summary, for example, might draft it while a person checks each one.

**Has reliability been shown repeatedly?**
Then the team can choose to widen the agent's autonomy in proportion. In the status summary case, the team might decide to let the agent lead that job.

**Is the team tempted to skip ahead because the agent works quickly?**
Speed argues for more care. Task completion tends to run at a higher rate on human-agent teams, which makes errors and misalignment more expensive. The course therefore calls setting the stage for success critical.